**Q: I'm writing the Claude Desktop profiles for our Claude for Government rollout on Macs, PCs and a few Linux boxes. `true` is a boolean, so I should type it as a boolean everywhere, right?**

Only on Linux. In the macOS and Windows profiles, write every value as a string, and that includes `true`. Take `disableDeploymentModeChooser`, the key that hides the claude.ai sign-in option. On macOS:

```xml
<key>disableDeploymentModeChooser</key>
<string>true</string>
```

On Windows, in a `.reg` file, it is a quoted string (`REG_SZ`) value:

```text
"disableDeploymentModeChooser"="true"
```

The Linux file, `/etc/claude-desktop/managed-settings.json`, is the exception. It uses native JSON types, so the same value has no quotation marks:

```json
"disableDeploymentModeChooser": true
```